**Where does the Brand Voice plugin put the guidelines after it generates them?**

By default they go in `.claude/brand-voice-guidelines.md` inside your working folder. Brand Voice is Tribe AI's plugin for Claude Cowork, published in Anthropic's knowledge-work-plugins GitHub repository. Its guideline-generation skill holds the instructions Claude follows to turn brand documents, call transcripts, discovery reports or your own input into brand voice guidelines. Saving the file is step 8 of that skill's generation workflow, titled "Save for Future Sessions". It comes after the steps that process sources, synthesize the guidelines, assign confidence scores, surface open questions, run a quality check and present a summary.